Whether a plant system needs a `custom-connector` engagement in Claude for Manufacturing depends on whether it belongs to a list of four. SAP S/4HANA, Epicor Kinetic, Plex, Tulip and the other registry rows outside that list all go through the `custom-connector` skill. The list itself is Oracle NetSuite, Infor M3, Microsoft 365 and Autodesk Fusion, the supported connectors that the plugin uses after they have been connected. A reader opening the plugin's `.mcp.json` will find just one of them declared there: Fusion.